Anthropic's advisor prompt for Haiku coding workloads begins by telling the executor (the model doing the task, such as Claude Haiku 4.5) what the beta advisor tool is and how a call works:

```text
Consult a stronger reviewer who sees your full conversation transcript.

No parameters. When you call advisor(), your entire history (task, every tool call and result) is automatically forwarded. The advisor sees exactly what you've done.
```

These lines describe the advisor model as a stronger reviewer and establish that `advisor()` needs no arguments. The prompt is intended for predominantly coding or write-task workloads, replacing the standard suggested timing and advice blocks.